A price guide for vintage cameras has Claude Opus 5.6 look up recent listings online and return model, condition and asking price as fields. Its developer has read that source references clash with schema-bound replies and braces for a failure. The call goes through, yet nothing in the result shows where a price came from.

Both observations are expected on the Claude API. Enabling citations together with JSON outputs (`output_config.format`) returns a 400 error, but web search is handled differently: the request succeeds, and the JSON carries no citations.

Web search is a server tool, so the JSON should be read from the last `text` block, because an earlier block can hold JSON or text written around the search. The Python and TypeScript parse helpers read the first `text` block, so these requests should call `client.messages.create()`.